Splitting responsibilities between tooling and application code is the recommended approach for Claude Managed Agents. Creating and updating agents and environments (the control plane) is left to the command line, while the application concerns itself with the data plane, starting sessions against a stored agent ID. Under this division, the definitions of agents and environments are files kept in version control, and the Anthropic CLI command that syncs those files is `ant apply`.